# Handover note: taking over our Anthropic organization's Terraform repository

You're inheriting a configuration that manages workspaces, service accounts, and federation through the Anthropic Terraform provider. These are the points to know before your first apply.

## What someone with the state can read

State is Terraform's plain-text record of what we configure. For organization resources it contains:

* How workspaces and service accounts are arranged
* Federation issuers and federation rules
* Identifiers of encryption keys
* Endpoint URLs and header names for OpenTelemetry destinations

None of these entries is a secret. Taken together, though, they show which people and service accounts can act in the organization.

The list grows if you add the `anthropic_organization_user` or `anthropic_organization_users` data source. Either one puts members' names, emails, and roles into state, also in plain text.

## Upgrading the provider

Keep the Terraform lock file committed, so that we pick the moment to move to a new release. Two things make this matter. The provider generally observes Semantic Versioning 2.0.0, yet some backward-incompatible changes can arrive in a minor version. It's also in beta, so resource types and their arguments may change in ways that force edits to our configuration.

## When a plan or apply hits an API error

The provider's report of an API error has four parts: the message, the error type, the endpoint, and the request ID. Save the request ID from the output. Problems go to the provider's GitHub repository as issues, at https://github.com/anthropics/terraform-provider-anthropic/issues, and the issue should include that ID.